Lucie maintains her company's internal tooling, including a hook and an MCP server that both read `ANTHROPIC_API_KEY` from the environment. Developers are about to sign in to the company's Enterprise Admin Console organization, which sends model requests through a gateway. She has started drafting a wrapper script to pass the key to her programs by hand.

The wrapper isn't needed. The computers name the organization in the `allowedAdminConsoleOrgUUIDs` managed setting, which requires Claude Code 2.1.336 or later. While a developer is signed in there, hooks and MCP servers still get `ANTHROPIC_API_KEY` and `ANTHROPIC_AUTH_TOKEN`, even when Claude Code itself sends requests to the console's connection and doesn't use the key.

These programs don't get the gateway's address, however. If one needs it, Lucie's admin sets the address in the managed `env`, for example as `ANTHROPIC_BASE_URL`.